# Worked example: putting a private GitHub repository into a Claude project

Priya wants Claude to help with her team's billing service, which lives in a private GitHub repository. She uses Claude's GitHub integration to add the code to a project.

She clicks "+" in the upper right corner of the project knowledge section and picks "GitHub". She could search her accessible repositories, but she pastes the repository URL instead.

The URL is valid, yet Claude cannot access the repository. The most likely cause of that result is a private repository, so Priya follows the link to the Claude GitHub App. A GitHub administrator could grant access there directly, to all repos or to specific ones. Priya lacks the necessary permissions, so she sends a request to her GitHub organization's administrators. They are notified by email, and she has to wait: syncing and accessing the repository in Claude becomes possible once they approve.

After approval, she selects the relevant files and folders in the file browser, and that content joins the project knowledge.

Two weeks later the team merges a large refactor. Priya clicks the "Sync" icon before asking anything new, which brings the project to the most up-to-date version of the codebase. A periodic refresh is recommended in general, and it matters most before a new analysis or after significant changes such as this one. The refactor also introduced a folder that she wants Claude to consider, so she opens the "Configure files" icon, which modifies the files and folders that Claude analyzes, and adds it.